A medical writer drafting a hypertension study keeps losing track of the short forms scattered through her document and wants one place where readers can look them up. The clinical trial protocol skill in Anthropic's life-sciences GitHub repository covers this in Section 10.14 (Abbreviations), part of Step 4, which is defined in `04-protocol-operations.md`.

Step 4 tells Claude to generate a comprehensive list, in alphabetical order and about 30 lines long, of all abbreviations used in the protocol. Each entry follows the format "Abbreviation | Full Term", for example:

```
BP | Blood Pressure
ECG | Electrocardiogram
```

The skill supplies example entries running from AE to WOCBP, but these are only a starting point. The instruction is to generate a complete list specific to the protocol, so the writer's list should reflect the terms that appear in her own study.